**`user_profile_billing_not_authorized` and its `401` counterpart**

`user_profile_billing_not_authorized`, returned with HTTP `403`, is what a request that bills a customer receives after that customer is unlinked in Linked billing (Claude Platform OAuth, beta). A request sent with the customer's access token can get `401 authentication_error` in its place. The connection's OAuth tokens stop working at the unlink, which means you can delete them from your secret store.